**Pruning an agent harness as Claude improves**

Dead weight in an agent harness, the software scaffolding around a model, can bottleneck Claude's performance, so Anthropic argues for removing it. Each step change in Claude's capability is, in Anthropic's view, an occasion to re-test assumptions about what Claude can't do. The April 2, 2026 article making this case recommends trimming an application's structure and boundaries over time, and it supplies one question for the job: "what can I stop doing?"